Oleg, a DevOps engineer, has a script that runs when a Claude Code helper agent finishes. He assumed the lists of background work and scheduled jobs in its input described what that helper had left behind, and he was puzzled to find entries that the helper never started.

His script is a `SubagentStop` hook. It receives two arrays, `background_tasks` and `session_crons`, the same ones that `Stop` hooks receive. Both are scoped to the parent session, not to the subagent that just finished. In this excerpt of the input, both are empty:

```json
{
  "hook_event_name": "SubagentStop",
  "agent_id": "def456",
  "agent_type": "Explore",
  "background_tasks": [],
  "session_crons": []
}
```

Oleg should read the arrays as the state of the parent session. For material about the subagent itself, the same input offers `agent_transcript_path`, the path to the subagent's own transcript.